After moderating several user messages in a single Claude API request, an application needs to know three things about each flagged message: which one it is, which unsafe categories it breaks, and why. The batch content moderation prompt requests these as `id`, `categories` and `explanation`, and instructs Claude to return a JSON object and nothing else. Every violating message becomes one entry in an array called `violations`:

```
{"violations": [{"id": <message id>, "categories": [list of violated categories], "explanation": <Explanation of why there's a violation>}]}
```